Over the years, a community theater's volunteer coordinator, Leila, has collected several alternate addresses on her mail account: one for auditions, one for ticket questions, one for a festival that ended. She wants to see them all, add one for the spring production, fix another and drop the festival one.

Alternate addresses like these are called aliases, and the Airmail plugin in the Claude marketplace has tools for them. The plugin connects Claude to the Airmail email client for macOS through Airmail's MCP server, whose listing shows four alias tools:

```
list_aliases
create_alias
update_alias
delete_alias
```

Leila's four wishes line up with the four names. Seeing what exists is `list_aliases`, the spring address is `create_alias`, the fix is `update_alias`, and removing the festival address is `delete_alias`. She needs Airmail on her Mac, since the listing says the bridge connects locally to Airmail there.